**Reviewing a large codebase and its diagrams together**

A team building a secure code review service chops each repository into small pieces and has a person retype architecture diagrams as text. Findings that span several files get lost between the pieces.

For an organization verified through Anthropic's verification programs, Claude Mythos 5 removes much of this work. Its context window, the amount of content it can work with at once, is 1M tokens, so far more of the repository can be reviewed together. It accepts both text and images as input, which lets the team send the diagrams as images alongside the source code.

Output has its own limits. Claude Mythos 5 produces text only, so the review comes back as written findings. The maximum output is 128K tokens, which is the limit on the synchronous Messages API. A report expected to run longer has to be split over multiple requests.